**We haven't set `otlpEndpoint`. If I put `CLAUDE_CODE_ENABLE_TELEMETRY` at `0` in the Enterprise Admin Console's Claude Code JSON, do Code sessions in Claude Desktop respect it?**

They do in Claude Desktop 20.24353.0 or later, for Code sessions outside SSH and WSL. When `otlpEndpoint` isn't set, those sessions follow `CLAUDE_CODE_ENABLE_TELEMETRY` and the `OTEL_LOG_` variables that you set to `0` in `env` on the **Claude Code** page:

```json
{
  "env": {"CLAUDE_CODE_ENABLE_TELEMETRY": "0"}
}
```

The exception is a computer whose Claude Code managed settings, such as a `managed-settings.json` file, set the same variable. On that computer, Code sessions don't follow the console's value for it.